Minutes Conversation Memory transcribes audio on the device using sealed local whisper.cpp. On-device summarization is optional and uses Apple Foundation Models on macOS 26+. A user may still have a retained preference for Parakeet or Apple Speech, but the plugin resolves such a preference to Whisper until those helpers support secure byte transport. The plugin is listed in the Claude marketplace.